**A read-only root volume and agent memory on macOS**

Because macOS keeps its root volume read-only, `mkdir` has no way to make a top-level `/mnt` directory. That blocks the usual host preparation for memory stores in Claude Managed Agents self-hosted sandboxes, a beta feature whose worker needs a writable `/mnt/memory`. The way around it uses the data volume, where writes are allowed. With administrator rights, create `/System/Volumes/Data/mnt/memory`, then have macOS expose `/System/Volumes/Data/mnt` as `/mnt` through a symbolic link. The file that tells macOS to create that link is `/etc/synthetic.conf`, which needs one added line.